**What a compaction summary keeps**

Compaction on the Claude API replaces an agent's older conversation with a model-written summary once the context crosses a token trigger. High-level facts central to the task usually survive in that summary: key figures the agent noted, the identities of the things it studied, and major comparisons. Obscure specifics usually do not. A single cell in an appendix table or a heterogeneity statistic tends to be dropped. In a Claude Cookbook run with a biology research agent, a check of the summary text found 3 of 3 high-level facts preserved and 0 of 3 obscure details preserved. This pattern is a tendency, not a guarantee.